`record_url` is a trial's address in the batch file of Anthropic's Clinical Trial Forecast skill: the registry's API v2 record, limited to the fields that the record shape needs. In runs with an outside registry route, a sub-agent gets the record from the connector's get-trial-details tool or by `web_fetch` of `record_url`; other runs use the attached records. If `record_url` returns an error, the sub-agent fetches the whole record instead and says so in its step's problem field:

```
https://clinicaltrials.gov/api/v2/studies/<NCT>?format=json
```